The head of internal tools at a logistics company wants to try a new routing add-on with the dispatch team first, and to be able to withdraw that arrangement when the trial ends.

The Claude API handles this through installation settings, which say which members an organization-owned Plugin is for. One path takes two methods:

```
POST   /v1/organizations/plugins/{plugin_id}/installation_settings/{target}
DELETE /v1/organizations/plugins/{plugin_id}/installation_settings/{target}
```

`POST` (Set Plugin Installation Setting) sets or changes the Plugin's installation setting for the whole organization or for one RBAC Group. `DELETE` (Remove Plugin Installation Setting) removes the Plugin's own installation setting for the whole organization or for one RBAC Group. For the trial, he would `POST` a setting for the dispatch team's RBAC Group, `POST` again if it needs changing, and `DELETE` it once the trial is over. Both calls apply to organization-owned Plugins.